**Message threads and `schema_enforcement_failed`**

Message threads on the Claude API change how you recover from `schema_enforcement_failed`, the stop reason that models later than Claude 5.5 can return when structured output misses its schema. The failed response can stay in the thread, so start a new thread without it. Streaming differs too: if the stream has already sent part of a strict tool call (a call to a `strict: true` tool), it ends with an `error` event.